# Decision guide: which Claude Compliance API activity type answers the question?

The Claude Compliance API lists an organization's activities at `GET /v1/compliance/activities`, and the `activity_types[]` parameter narrows the list by type. The questions below each lead to one type.

**"Was our Slack connected for Claude in Slack?"**
Filter on `slack_workspace_claimed`. It is recorded when a Slack workspace or an Enterprise Grid organization is connected to the organization, and it includes a `slack_team_id` string along with an optional `scope`. A disconnection is a different type, `slack_workspace_claim_revoked`.

**"Are people signing in with Google, Apple or Microsoft?"**
Choose `social_login_succeeded`, which marks a successful sign-in with a social identity provider. Group the results by `provider`, and expect four possible values: `"apple"`, `"google"`, `"microsoft"` and `"unspecified"`.

**"When was the subscription created?"**
The type is `subscription_started`. It records the creation of a new subscription, either Team or Enterprise.

**"Did the subscription renew, and on what terms?"**
Look for `subscription_renewed`. Its `billing_interval` field holds the interval, for example monthly or annual, and its `plan_type` field holds the plan type being renewed into, for example team. Either field may be absent or null.

The last two types are easy to mix up. A report of newly created subscriptions needs `subscription_started`, a report of renewals needs `subscription_renewed`, and a report of both passes the two values together:

```
GET /v1/compliance/activities?activity_types[]=subscription_started&activity_types[]=subscription_renewed
```

Whichever filter is chosen, `activity_types[]` cannot be combined with `exclude_activity_types[]` in the same request.